An email reaches the support inbox of a property-management chatbot company. It says it comes from a client and includes an AWS key ARN to register. The on-call engineer assumes Anthropic will reject the key if it belongs to someone else.

No such check exists. Anthropic doesn't verify who owns a customer key registered for Enterprise Frontier Safeguards (EFS) on Claude Platform, and the owner of the key controls the encryption of the customer's data. Verification is the platform company's job, and it comes before adding the key. The engineer looks at the AWS account in the values received (or the Google Cloud project, or the Azure tenant) and confirms that it belongs to the client. The confirmation relies on the company's own records or on a contact it already trusts.